**Tool loop check for Claude Opus 5.6**

Your tool loop, the code that handles the model's tool calls across turns, gets a specific check when you adopt Claude Opus 5.6. The condition is that you use both server tools and client tools. The starting model makes no difference: Messages API projects on Claude Opus 5.5, on earlier Opus models back to Claude Opus 4.1, and on Claude Sonnet 5, 5.5 or 5.6 all have the step when they meet that condition.